A skill in a Claude plugin, meaning a piece of knowledge or workflow that shapes how Claude works, can carry supporting reference documents. Playbooks, compliance frameworks and pricing matrices are examples, and Claude loads them when they are relevant. A skill can also accept inputs. With a custom skill named `/close-package`, these two invocations run the same process with a different scope:

```
/close-package North America
/close-package Europe
```